**Q: Can I stop new designs and decks in Claude Desktop on 3P but let people keep editing old ones?**

Yes. Two boolean managed-configuration keys, both available since version 4.16336.0, control creation. `artifactsDesignEnabled` ("Allow Design") lets users make new designs, and `artifactsSlidesEnabled` ("Allow Slides") lets them make new slide decks. Each works while Artifacts (`artifactsEnabled`) is on. With Design off, users can still open and change existing designs; with Slides off, they can still open and change existing decks.

```json
{
  "artifactsEnabled": true,
  "artifactsDesignEnabled": false,
  "artifactsSlidesEnabled": false
}
```

Keep `artifactsEnabled` on, since existing designs and decks cannot be opened while it is off or unset.